A developer at an events agency asks for several Zoom features when her app starts up, and she wants to learn straight away which of them a given attendee's Zoom client can't provide, so that the app can carry on without them. In the Zoom Apps SDK, those requested features are the `capabilities` passed to `zoomSdk.config()`. The Zoom plugin's zoom-apps-sdk migration guide, in the GitHub repository anthropics/knowledge-work-plugins, says to check `unsupportedApis` on the object that `config()` returns, since not every API is available in every client version.

The guide's example uses a capability named `newFeature`:

```javascript
const config = await zoomSdk.config({
  capabilities: ['authorize', 'getMeetingContext', 'newFeature'],
  version: '0.16'
});

if (config.unsupportedApis.includes('newFeature')) {
  console.log('newFeature not available in this client version');
  // Graceful degradation
}
```

When a requested capability appears in `unsupportedApis`, it is unavailable in that client version, and the app should degrade gracefully.